Whenever a team changes a launched agent's model, prompt or one of its tools, it can run a regression test with tooling it built before launch. Anthropic advises developing that tooling on synthetic data while the other parts of the production stack are being worked on. The tooling in question is the evaluation harness, the component that runs and scores test cases, as set out in the December 14, 2026 article "Don't let infrastructure slow down your agent build."